**Getting telemetry out of a short-lived agent task**

A brief Claude Agent SDK task may end before the Claude Code CLI's next scheduled OpenTelemetry export, leaving the data dependent on a time-limited flush at exit. To have metrics, logs and traces delivered while the task is still running, make every signal export more often. Each signal has its own interval variable, and the first is spelled `METRIC`, singular. This TypeScript example lowers all three:

```typescript
const otelEnv = {
  // ... exporter configuration ...
  OTEL_METRIC_EXPORT_INTERVAL: "1000",
  OTEL_LOGS_EXPORT_INTERVAL: "1000",
  OTEL_TRACES_EXPORT_INTERVAL: "1000",
};
```